An office administrator at a company on a Team plan wants Claude to click and type through an old scheduling program on her screen, as it does for a friend on a personal subscription. She selects "Cowork," describes the job, and Claude doesn't take over the screen.

The feature is computer use in Claude Cowork, which is available on Pro, Max, and Ultra plans. On Team and Enterprise plans it is in beta and rolling out to organizations gradually, so her company may not have it yet. On those plans it doesn't work in tasks started with the "Cowork" option. It works in the new Claude experience, which combines chat and Cowork, once an owner turns it on. She should ask an owner to do that, and she needs the Claude Desktop app open on her computer.